**Sample success response for a vault credential delete**

*Need to mock the Claude API's delete-credential call in tests. Status code and body on success? I was going to use 204 with no content.*

Use HTTP 200 with a JSON body. A successful call to the beta Delete a Credential endpoint, `DELETE /v1/vaults/{vault_id}/credentials/{credential_id}`, returns a response like this:

```json
{
  "id": "vcrd_011CZkZEMt8gZan2iYPQfSkw",
  "type": "vault_credential_deleted",
  "vault_credential_id": "vcrd_011CZkZEMt8gZan2iYPQfSkw"
}
```

In your mock, give `id` and `vault_credential_id` the same value, because the real API always does. The `id` field is deprecated, so assertions should check `vault_credential_id` and the `type` string `"vault_credential_deleted"`.